A purchasing coordinator asks how many open orders the plant has, and the system hands back only the first page of results along with a ready-made total. Two rules in the Claude for Manufacturing plugin's `shared/absent-is-not-zero.md` apply. The first concerns calls that are constrained, such as by a filter, or paginated, meaning returned a page at a time. Such a call describes its own slice and never the whole, so totals come from an unconstrained source or are labelled as partial. The second concerns a payload, the data a system returns, that offers both a summary and the rows the summary was computed from. In that case the skill is told to total the rows. Anthropic's guidance puts the reason in one line: "A summary is a convenience, not a source."